When the sum of your daily rows disagrees with an unbucketed total requested with the same timestamps, check where each range really ended. An `ending_at` of 16:25 UTC drops to 16:00 in a read with no bucket width, but to midnight UTC in a read with `time_bucket_width=1d`, and the start is treated likewise. Claude Platform's beta Usage and Cost Analytics API rounds both ends down this way. Placing both ends on UTC midnight, a boundary neither read moves, makes the comparison valid.